Variables exported for one program are visible to other programs launched from the same terminal, and that matters when working with self-hosted Claude Managed Agents. The address and key that route `ant` commands such as `ant beta:agents list` to your server are also picked up by `docker compose` and by Claude Code. Open a different terminal for those two tools. The shared variables are `ANTHROPIC_BASE_URL` and `ANTHROPIC_API_KEY`, and they should be set for your server only in the terminal kept for it.